A developer maintaining a newsroom research assistant on Claude Platform is writing a runbook. One entry covers cutting off Anthropic's ability to read stored data by switching off the newsroom's own encryption key. She needs to write down how long the cutoff takes, and her draft says "instantly."

The right figure is about an hour. The newsroom uses customer-managed encryption keys (CMEK), so Anthropic encrypts certain data at rest with a key kept in the newsroom's AWS KMS, Google Cloud KMS, or Azure Key Vault. Once the customer disables that key, Anthropic loses the ability to decrypt the protected data within about an hour. The runbook should allow for that window and apply it only to data the key protects, meaning covered data written after the key took effect. It should also say "disable" precisely: if the key is deleted, Anthropic can't recover the data.